Preparing to question a witness in an unfamiliar court, a junior associate finds that the line listing the governing rules in her draft outline has a warning beside it. She asks whether something went wrong.

The warning is part of the template. In the `/deposition-prep` skill of the litigation-legal plugin, from Anthropic's claude-for-legal GitHub repository, the outline's rules field reads:

```markdown
**Applicable deposition rules:** [FRCP 30 / state rule / local rule / standing order — with pinpoint cites] `[UNCERTAIN — verify currency]`
```

The field lists whichever authority governs the deposition: FRCP 30, the state rule, the local rule or the judge's standing order, with pinpoint cites. The skill uses `UNCERTAIN` markers for legal points that have not been confirmed against current authority. The associate should look up each rule on Westlaw, CourtListener or her research platform and confirm its currency and scope before the deposition.